**Primary scaffolds for economics, perspective and synthesis**

Anthropic's `k12-lesson-differentiation` skill, which adapts an existing lesson into tiered versions, assigns a primary scaffold to each social studies thinking type in its reference file. Economic decision-making and trade-offs are paired with a cost-benefit or scarcity organizer. Multiple perspectives and point of view are paired with a two-column perspective organizer. Comparative or synthesis thinking is paired with a T-chart or an evidence synthesis matrix.